# How a Claude Code Plugin Becomes Usable

A plugin in Claude Code does not work merely because a settings file names it. It passes through three stages: it is declared, then fetched, then loaded. A plugin that misbehaves has usually stalled at one of them, so the first diagnostic question is how far it got.

## Declared

Settings files state intent. The `enabledPlugins` key says which plugins should be on. The `extraKnownMarketplaces` key says which marketplaces, the catalogs that plugins are installed from, should exist.

## Fetched

What Claude Code has downloaded lives under `~/.claude/plugins/`, along with records of it:

| Item | Contents |
| :- | :- |
| `known_marketplaces.json` | Each fetched marketplace, with `source`, `installLocation`, `lastUpdated`, and `autoUpdate` |
| `installed_plugins.json` | Each install, with `scope`, `installPath`, and `version` |
| `cache/` | The plugin files |

Each user has a single `known_marketplaces.json`. A marketplace added while working in one project is therefore available in all of that user's projects.

## Loaded

The running session holds its own plugin set, the one that Claude Code loaded at startup or at the most recent reload. Files on disk can move ahead of that set. When you install, update, enable, or disable a plugin anywhere other than the `/plugin` panel, run `/reload-plugins` in the session or start a new session.

## Reading the stages together

Each stage leaves different evidence. Settings show what should happen, the records and `cache/` show what was fetched, and the session shows what is active now. A plugin that is `true` in `enabledPlugins` and recorded in `installed_plugins.json` has cleared two stages, and the remaining question is whether the session has loaded it since the change.